**Removing a GitHub token from sandboxed Bash commands in Claude Code**

Turning on credential scrubbing for subprocesses with `CLAUDE_CODE_SUBPROCESS_ENV_SCRUB=1` doesn't hide a GitHub token from the commands Claude Code runs. `gh` and GitHub API scripts need one, so `GH_TOKEN`, `GITHUB_TOKEN`, `GITHUB_ENTERPRISE_TOKEN`, and `GH_ENTERPRISE_TOKEN` all pass through. In GitHub Actions, the response is to limit the job's `permissions` to the minimum required. When sandboxed Bash commands should start without the token in their environment, the setting to use is `sandbox.credentials`, with a `deny` entry added under it.